**`!`, `@` and `/` in a prompt from an SSH link**

The `q` parameter of a Claude Desktop SSH link (`claude://code/new` with `ssh_host`, Desktop v2.110.0 or later) prefills the prompt box, and special characters in that text are handled differently from one another. A leading `!` counts as plain text, and so does an `@` file mention. A leading `/` is the exception, because it can still make the prompt a command. That command runs only if the user sends the prompt.